Kwame maintains a nightly job at a logistics firm that makes many Zoom API calls. He notices that the script asks Zoom for fresh credentials before every single call and wonders whether that is necessary.

The Zoom plugin's OAuth token lifecycle guide, in Anthropic's knowledge-work-plugins repository, marks that pattern as wrong. His job uses S2S OAuth, where the access token lasts 1 hour and there is no refresh token, so the app requests a new token before expiration. The guide recommends caching the token in Redis with a TTL (time to live) 10 seconds shorter than the token's lifetime:

```javascript
await redis.setex('zoom_token', expires_in - 10, access_token);
```

Here `expires_in` and `access_token` come from Zoom's token response. The cached entry disappears 10 seconds before the token actually expires, and only then does the job request a new token.